A smart-home hub lets Claude dim lights and set thermostats through tools, and its developer has written repair code for arguments that arrive in an unexpected shape. Strict tool use addresses this: set `strict: true` on the tools in a Messages API (`/v1/messages`) request. It uses the same grammar pipeline as structured outputs and follows the same retention rules.

Prompts and Claude's outputs are not stored. Only the JSON schema is cached, for up to 24 hours since its last use. In the Messages API, structured outputs and strict tool use are HIPAA eligible. For zero data retention (ZDR), both Legacy and the beta Enterprise Frontier Safeguards (EFS) form, they are "Yes (qualified)", because the schema is briefly retained. Protected health information (PHI) must not be included in JSON schema definitions. Under EFS ZDR, a customer-managed key turns off structured outputs with Claude Fable and Claude Mythos models.